**The Oracle AI Data Platform Workbench Spark Connectors plugin**

Among the plugins listed in the Claude plugin marketplace on claude.com is one named Oracle AI Data Platform Workbench Spark Connectors. It is built for Claude Code, and what it supplies is a set of Spark connector skills for Oracle AI Data Platform Workbench. The listing calls these units "connector skills," and they are organized around the kinds of data source that the workbench connects to.

The marketplace page gives two different totals for those skills. Its short summary counts 26 connector skills and describes their reach by category: Oracle, OCI, SaaS, JDBC, object storage, streaming, REST, Excel and multi-cloud data sources. That summary also singles out dedicated guidance for DB2 and for Azure SQL. Further down the same page, the longer description puts the number at 18 connector skills. Both figures are published side by side, so a statement about the size of the plugin is accurate only when it says whether it follows the summary (26) or the longer description (18).

The first data source that the longer description names is Oracle's Autonomous Database family, which it writes as "Oracle Autonomous DB family (ALH/ADW/ATP)". Three members of the family are therefore in scope: ALH, ADW and ATP. For this family the listing also states how a connection is authenticated, naming three routes: a wallet, an IAM-DB-Token, or an API key. The listing's own shorthand for those options is "wallet/IAM-DB-Token/API-key".